**Fields of Claude Code's `spellcheck` setting**

*Question:* I have both aspell and hunspell installed. How do I pick one for Claude Code's prompt spell checking, and can I change the color?

*Answer:* The `spellcheck` object, set in user or managed settings, has four fields:

- `enabled`: a Boolean.
- `checker`: `"aspell"`, `"hunspell"`, `"ispell"`, or `"auto"`. The default, `"auto"`, takes the first of the three found on `PATH`.
- `language`: the dictionary name handed to the checker; if omitted, the checker's own dictionary is used.
- `color`: a terminal color name, `#rrggbb`, `rgb(r,g,b)`, `ansi256(n)`, or `ansi:<name>`; if omitted, the theme's error color.

```json
{
  "spellcheck": { "enabled": true, "checker": "hunspell", "color": "#ff8800" }
}
```